A consultation, in Claude Managed Agents (beta), is the exchange in which a session's primary thread gets strategic guidance from its advisor model. Its input is the primary thread's conversation up to that point, sent again with every consultation. The input therefore grows with the session: a consultation late in a long session uses more input tokens than one near the start. Those tokens are billed at the advisor model's rates and appear in the session's usage totals. Advisor models are not available on Amazon Bedrock.